# Configuration review: a draft Intune policy for Claude for Intune

An admin at an Enterprise plan organization submitted this draft app-protection policy for Claude for Intune, the managed version of Claude for iOS (iOS or iPadOS 18.0 or later).

| Item | Draft |
|---|---|
| Created through | "Apps," then "Protection" under **Manage apps**, then "+ Create," "iOS/iPadOS" |
| **Basics** tab | Name entered |
| **Target policy to** | "Selected apps" |
| App | None, because the search found nothing |
| Devices covered | Intune-managed only, since all phones are company-owned |
| Employee notice | "Install Claude from the App Store" |

**Path and target: approved.** The first three rows match the procedure in the Microsoft Intune admin center. Data protection, Access requirements and Conditional launch can be set as the organization needs.

**App: fix.** The search fails because Microsoft hasn't yet listed Claude for Intune as a protected app. Click "+ Select custom apps," enter `com.anthropic.claudeforintune`, select it so that it lands under **Selected Apps**, and verify that it then appears under **Custom apps**. After Microsoft adds the app to its protected apps list, you'll pick it from the public apps instead.

**Devices: fix.** Remove the limit, whether it comes from the device-type setting or an assignment filter. An App Store copy of the app can count as unmanaged on an enrolled phone, in which case the policy skips it and the employee is signed out just after sign-in.

**Notice: fix.** The standard Claude app is a separate app, and the organization's app-protection policies apply to Claude for Intune. Where Intune protection is required, name Claude for Intune, which the App Store shows as "Claude Intune."